Because some MCP clients namespace server tools in their UI, the Zoom plugin in anthropics/knowledge-work-plugins treats raw tool names as authoritative for Zoom's Whiteboard MCP server. Eight such names exist in its list. Five begin with create: `create_a_whiteboard`, `create_a_whiteboard_by_script`, `create_a_whiteboard_for_brainstorming`, `create_a_whiteboard_for_meeting_summary` and `create_a_whiteboard_for_strategy_analysis`. The other three are `list_whiteboards`, `get_a_whiteboard` and `update_a_whiteboard_metadata`. This list appears in the plugin's `zoom-mcp/whiteboard` skill.